# Briefing for a claude.ai Owner: answering "can we have an MCP tunnel?"

A team lead wants members to call a private Model Context Protocol (MCP) server from claude.ai. An MCP tunnel does that job by exposing the server as a custom connector. As an Owner (a member with the Owner or Primary Owner role), you can settle the request with four checks.

| Check | Continue if | Otherwise |
|---|---|---|
| Plan | The organization is on Claude Enterprise | Tunnels in claude.ai aren't offered on other plans |
| Compliance configuration | Yours doesn't exclude tunnels | Tunnels are unavailable |
| Access | Anthropic has turned tunnels on for you | Ask your Anthropic account team |
| Place to run the stack | Kubernetes or a Linux host | Those are the two deployment targets |

**On compliance.** The HIPAA configuration is a clear no: an organization that uses it can't use MCP tunnels in claude.ai. Treat HIPAA as an example and not the whole list, since tunnels are unavailable under some other compliance configurations too.

**On access.** An Enterprise plan doesn't grant it automatically, and you can't enable it yourself. Send the account team your organization ID from **Organization settings > Organization and access**. Once access is granted, **Tunnels** appears in **Organization settings**. Organizations from the claude.ai research preview already see that page, yet they must still request access before upgrading.

**On deployment.** Your infrastructure team runs the tunnel stack, a few containers, inside your network using tokens that you create. A Kubernetes cluster calls for Helm, and a Linux host calls for Docker Compose. Whichever they pick, the setup includes a test of a tool call.